Imagine a report drafted through the Claude Messages API that breaks off partway. The application can append a short notice so that the reader knows the text is incomplete, or it can continue generation from the point where the response stopped. The cause of the cutoff appears in `stop_reason`. A token limit produces `max_tokens`, and a full context window produces `model_context_window_exceeded`, a value available on Claude 4.5 and later models (earlier models need the `model-context-window-exceeded-2025-08-26` beta header). With Resumable Messages (beta) enabled, that feature's own procedure applies to these stop reasons.